**`ANTHROPIC_AUTH_TOKEN` and `ANTHROPIC_API_KEY` for Admin API calls**

`ANTHROPIC_AUTH_TOKEN` is the environment variable from which the `ant` CLI and the Claude client SDKs read an OAuth token for the Admin API; that token is an `org:admin` token. Its counterpart, `ANTHROPIC_API_KEY`, holds an Admin API key. Either credential was accepted when Admin API support arrived under `client.beta.organization` on August 26, 2026.

```bash
# Option 1: an Admin API key
export ANTHROPIC_API_KEY="<Admin API key>"

# Option 2: an org:admin OAuth token
export ANTHROPIC_AUTH_TOKEN="<org:admin OAuth token>"
```